What was said, who said it, and whether the message is complete can all be read from one live transcription object in the Zoom Meeting SDK for Windows. The text comes from `GetMessageContent()` as a `const zchar_t*`. The speaker comes from `GetSpeakerID()`, which the Zoom plugin's captions example stores in an `unsigned int`. The operation type, an `SDKLiveTranscriptionOperationType`, comes from `GetMessageOperationType()`. All three are methods of `ILiveTranscriptionMessageInfo`, passed to handlers such as this one:

```cpp
void ClosedCaptionControllerEventListener::onLiveTranscriptionMsgInfoReceived(
    ILiveTranscriptionMessageInfo* messageInfo
)
```